**Q: I thought server-side code execution only worked when calling Anthropic directly. Procurement wants us on AWS, so do we lose it?**

You keep it on Claude Platform on AWS. Claude's code execution tool, which runs Bash and Python in a sandboxed container, is a stable feature on four platforms:

- Claude API
- Claude Platform on AWS
- Claude Models on Google Cloud (Anthropic managed)
- Microsoft Foundry (hosted on Anthropic)

Match the offering name carefully, including the qualifiers in parentheses, because these are the specific offerings that have the tool. One model has narrower coverage: with Claude Mythos Preview (`claude-mythos-preview`), code execution is supported on the Claude API and Microsoft Foundry.